On Claude Platform, `web_fetch_result` is the content type inside a `web_fetch_tool_result` block when the web fetch tool succeeds. The outer block carries a `tool_use_id` that links it to Claude's fetch request. The result has three fields: `url` is the address that was fetched, `content` is a document block with the fetched material, and `retrieved_at` is the retrieval timestamp.

```json
{
  "type": "web_fetch_tool_result",
  "tool_use_id": "srvtoolu_01234567890abcdef",
  "content": {
    "type": "web_fetch_result",
    "url": "https://example.com/article",
    "content": {
      "type": "document",
      "source": {
        "type": "text",
        "media_type": "text/plain",
        "data": "Full text content of the article..."
      },
      "title": "Article Title",
      "citations": { "enabled": true }
    },
    "retrieved_at": "2025-08-25T10:30:00Z"
  }
}
```